A Claude Managed Agents job with no need for the web should run with both web tools, `web_fetch` and `web_search`, switched off through `enabled: false`. Where web access is part of the work and the environment's networking is `limited`, the wanted sites belong in the environment's `allowed_hosts` list and also in the tool-level `allowed_domains` list. To exclude particular sites, the tool offers `blocked_domains` instead.